**April 15, 2024 Anthropic consumer ToS update: what were the main changes?**

Anthropic highlighted four key changes to its Consumer Terms of Service, effective April 15, 2024:

1. Enhanced clarity: the terms were reorganized and simplified, with some help from Claude.
2. An updated definition of "Providers", which came to include Anthropic's affiliates, licensors, distributors, and service providers. Providers were also clarified to be intended third-party beneficiaries of specified disclaimers and limitations of liability.
3. Clarified terms about software updates, including that Anthropic may offer automatic updates.
4. Clarified terms about open source, stating that Anthropic's software may include open source software and describing how those licenses interact with the terms.

This list summarizes the key changes, and Anthropic encouraged users to read the full updated terms.